**Q: Checking my reading of the Zoom plugin's recording download retry code: when the request comes back 401, it gets a fresh token and tries the download again, right?**

That reading is correct. In the Recording Download Pipeline guide of the partner-built Zoom plugin (anthropics/knowledge-work-plugins), the `catch` block inside `downloadWithRetry` checks for HTTP 401 and runs `await refreshAccessToken()`. It then rethrows the error, and the `async-retry` package responds to the throw by attempting the download again.

```javascript
if (error.response?.status === 401) {
  // Refresh token and retry
  await refreshAccessToken();
}
throw error;  // Retry
```

The `throw` sits outside the 401 check, so any other error is also rethrown and retried, without the token refresh. Only a 404 avoids this path, because the code bails out on it earlier as a permanent error.